**If I keep using one Claude chat for a long project, do I need to paste in my earlier work each time? I thought it only looked at my latest message.**

It looks at more than the latest message. Claude reads the whole chat each time, so one ongoing conversation keeps track of the work you did earlier in it. There is one limit to know: if the chat gets very long, Claude works from a summary of the earlier parts. The Claude Academy course AI Fluency for Scientists (beta) relies on this behavior by having learners use a single chat for most of the course, so that Claude keeps track of their work and the five experiments listed in that chat.